**Four teams, four next steps after the forward proxy is ready**

Each team below runs a Claude Enterprise MCP tunnel and has had its network team configure the HTTP forward proxy: the required settings are applied, and the connection has no time limit and no size limit. The cases are tested in this order, and the first match wins.

**Team A: setup failed.** This case outranks the others, so the team runs setup again. As soon as it passes, the team has any setup token revoked, checks the tunnel's certificate authorities (CAs), finishes the install or procedure that failed along with the rest of its repair, and runs the tunnel client's `doctor` check.

**Team B: a new install begun with the add-a-cluster or add-a-host steps.** The team resumes those steps where it stopped, and its forward proxy procedure ends there.

**Team C: any other new install.** The team follows the Helm or Docker Compose setup from the start, or from where it paused. That setup handles what remains, including revoking any setup token once setup passes.

**Team D: the stack is already running.** The team applies the change, then handles token revocation, the CA check and `doctor`. It also asked the network team to leave the direct route to Anthropic open until `doctor` passes.

Prompt revocation matters because of what a setup token allows. Anyone who holds one can add or revoke a CA on the tunnel until it is revoked or expires, while a running install works without it. An Owner revokes it under **Setup tokens** on the tunnel's page.